**Setting up an advisor for Mythos 5.1**

*First time adding the advisor tool. My requests use `claude-mythos-5-1`. What can go in the tool's `model` field, and is there anything else that will trip me up?*

Four values work. With the Claude API advisor tool (beta), a `claude-mythos-5-1` or `claude-fable-5-1` executor (the request's top-level `model`) accepts only `claude-mythos-5-2`, `claude-fable-5-2`, `claude-mythos-5-1` or `claude-fable-5-1` as advisor. Anything else is an invalid pair and returns `400 invalid_request_error`.

```json
{"type": "advisor_20260301", "name": "advisor", "model": "claude-mythos-5-2"}
```

The second trap is `tool_choice`. Claude Mythos 5.1 and Claude Fable 5.1 reject a forced `tool_choice`, so you can't compel the consultation through that parameter. Nudge it from the prompt instead, for example by asking the executor to consult the advisor before it plans. Send the `anthropic-beta: advisor-tool-2026-03-01` header too.